**One-turn reminders that don't break the cache**

Deleting anything from earlier history changes the prefix that the Claude API prompt cache matches on. A reminder such as "run the tests before replying" that is inserted on one request and removed on the next therefore causes a miss. The remedy is to scope the reminder to its turn and never remove it: send it as a system message with `clear_at: "next_user_message"` and keep it in `messages[]`. The request needs the beta header `mid-conversation-system-clear-at-2026-08-21`. Availability matches mid-conversation system messages: Claude Opus 4.8/5/5.5/5.6, Fable 5/5.1/5.2, Mythos 5/5.1/5.2, Sonnet 5.5/5.6 and Haiku 5.5.